Whenever a request is refused, a junior engineer at a drone-mapping startup asks an administrator to log in and read out what the credential is allowed to do. The answer is already in the response.

A 403 `permission_error` from the Claude Platform Compliance API that begins `Missing required scopes.` spells out both sides:

```text
Missing required scopes. Got: ['read:compliance_user_data'] Needed one of: ['read:compliance_org_data', 'read:org_audit']
```

`Got:` lists the scopes (named permissions) held by the key sent in `x-api-key`. `Needed one of:` appears for read endpoints and lists alternatives, so a single match is enough. A delete endpoint uses the label `Needed:` and names the scope it requires. Comparing the lists shows the gap without opening the Claude Console or claude.ai. People can read the text, but code should match on the status and `error.type`, because messages might be reworded over time.